`CLAUDE_JOB_DIR` is set by Claude Code in each background session and contains that session's `~/.claude/jobs/<id>` directory. Shell commands the session runs inherit the variable. Scratch files belong in `$CLAUDE_JOB_DIR/tmp`, where Claude's `Write` and `Edit` tool calls don't prompt for permission. The directory is temporary: it is removed when the session is deleted.

```bash
echo "scratch notes" > "$CLAUDE_JOB_DIR/tmp/notes.txt"
```